**Paying more and waiting longer for better reasoning**

A larger bill, a slower reply and extra code to handle the response are the price of one Claude API option. The bill grows since the tokens Claude spends on thinking are charged, and the wait grows since that thinking happens before the answer. In exchange, a developer gets stronger reasoning on complex tasks, more accurate answers to difficult problems and a view into Claude's thought process. The option that makes this exchange is extended thinking.